Citations that point readers to page numbers, counted from 1, come from the PDF document type in the Claude API. A developer holding a report saved as a PDF with text content can send that file as a document with citations enabled. Text extraction is handled by the API, which then divides what it extracted into sentences for Claude to cite.